**Does an agent eval need a judge at all?**

Most of what matters after a Claude agent has acted on an environment can be settled by code: whether tests pass, whether the diff applies, whether expected values exist. Those programmatic end-state checks carry the score. A few questions remain invisible to them. Is the change easy to read? Is the diff as small as it could be? Is the PR description any good? For such matters of taste, and only for them, the eval adds a rubric or pairwise judge as an extra layer.